# Comparison: two cursor-related variables in Claude Code

Two Claude Code environment variables affect the terminal cursor, but they serve different assistive tools.

**`CLAUDE_CODE_ACCESSIBILITY` is for screen magnifiers.** Setting it to `1` gives you a terminal cursor that stays visible for a magnifier such as macOS Zoom. The cursor moves with the input caret. In menus and panels such as `/config` and `/plugin`, it moves with the highlighted row. In Bash or Zsh:

```bash
export CLAUDE_CODE_ACCESSIBILITY=1
```

**`CLAUDE_AX_PREPARK_MS` is for screen reader mode**, the opt-in mode in which Claude Code prints plain, labeled lines for VoiceOver or NVDA. Its value is a count of milliseconds. When you set it, Claude Code keeps the cursor at the start of the current line for that long before writing a new or changed line. It requires Claude Code v2.1.233 or later.

| | `CLAUDE_CODE_ACCESSIBILITY` | `CLAUDE_AX_PREPARK_MS` |
| :- | :- | :- |
| Intended for | Screen magnifiers | Screen reader mode |
| Value | `1` | Milliseconds |
| Cursor effect | Stays visible and follows the caret or highlighted row | Held at line start before a write |

To choose, ask which tool you depend on. Someone who uses a magnifier instead of a screen reader should set `CLAUDE_CODE_ACCESSIBILITY` and leave screen reader mode off. Two other needs are likewise met without that mode: the `prefersReducedMotion` setting handles reduced motion, and the `theme` setting provides colorblind-friendly colors.